Cache diagnostics is a troubleshooting aid for prompt caching on the Claude API. It has the API compare consecutive requests and report where the prompt prefix, the leading part of the prompt that the cache reuses, diverged. In doing so it automatically handles many of the steps that a developer would otherwise work through by hand when caching behaves unexpectedly.